**Briefing: Claude Code 2.1.257 for teams that connect through a gateway**

*New model.* Claude Code 2.1.257 added Claude Fable 5.1, model ID `claude-fable-5-1`, and made it the default Fable model. The changelog lists 1M context, a price of $10/$50 per Mtok (million tokens) and cache reads at $0.25/Mtok for this model.

*Exception for Claude apps gateway sessions.* In those sessions the `fable` and `best` aliases did not move to the new model. The release kept them resolving to Fable 5 "for now", because a gateway that has not yet been configured for Fable 5.1 rejects it. A user who wants Fable 5.1 picks it in `/model`.

*Model discovery.* Gateway model discovery fills the `/model` picker with entries found on the gateway, and it is turned on with this variable:

```bash
CLAUDE_CODE_ENABLE_GATEWAY_MODEL_DISCOVERY=1
```

From 2.1.257, discovery runs even when `CLAUDE_CODE_DISABLE_NONESSENTIAL_TRAFFIC` is set. The stated reason is that it queries only the user's own gateway. A gateway can also supply a `description` for each discovered entry. Entries that arrive without one still read "From gateway".

*Certificates and logs.* Sign-in and token refresh requests to the Claude apps gateway now verify the gateway's pinned TLS certificate, a check that the managed settings fetch was already making. In a separate change, debug and error logs for MCP connections and OAuth now redact credentials carried in an MCP server's URL or request headers.